**Once Claude in Chrome finishes sorting my Google Drive, how will I know what it did? I'm a bit nervous about opening Drive and not recognizing anything.**

You get a report. The Claude in Chrome extension tells you what it organized, what it moved, and what needs your decision before it goes further. A report can list the new folders with their contents and then the items awaiting review. Those might include sets of duplicates, such as several versions of Resume.pdf in different folders, and old files to consider archiving, such as documents last opened years ago. It can also name files that Claude could not categorize, like a blank Untitled.gdoc or a scan whose content it could not determine.